Four kinds of doubt can arise in DMCA work: whether a use is fair, whether the user's side holds the rights, whether it actually owns the work, and whether fair use defeats a claim on the receiving side. When any of these is uncertain, the instruction to Claude is to lay out the factors and flag the matter for an attorney, with no silent decision. This rule is stated in `/ip-legal:takedown`, a skill in Anthropic's claude-for-legal repository, which takes it from the practice profile's `## Decision posture on subjective legal calls` heading.